Claude Platform on AWS and Claude Models on Google Cloud (Anthropic managed) are two inference providers for Claude Desktop on third-party (3P), the mode that routes Claude Desktop inference through a provider the organization configures. On both, users' conversations are sent to Anthropic. Anthropic's business associate agreement (BAA) doesn't cover Claude Desktop on either provider, even with HIPAA readiness enabled. Keep protected health information (PHI) out of sessions that use them.